**I'm writing an internal runbook for creating our Claude encryption key in the AWS console. What are the wizard screens, in order, and what do I select?**

For a Claude customer-managed encryption key (CMEK), open the AWS KMS console in the key's region, go to **Customer managed keys** and click **Create key**. The screens are:

1. **Configure key:** Symmetric, Encrypt and decrypt, and under **Advanced options**, key material origin KMS and Single-Region key.
2. **Add labels:** an alias such as `anthropic-cmek`.
3. **Define key administrative permissions:** select no one.
4. **Define key usage permissions:** select no one and leave **Other AWS accounts** empty.
5. **Edit key policy:** click **Edit** and replace the whole policy with your CMEK key policy.
6. **Review:** click **Finish**.

End the runbook by copying the new key's ARN for whoever adds it in Claude.